**Q: I sit next to someone on the exact same seat tier as me in Claude for Government, yet he has a model in Claude Desktop that I can't find anywhere. Do I need to request a different tier?**

A tier change isn't the step to take here. Since you two share a seat tier (the assignment that decides which models you are allowed), check your app version instead. Some models in Claude for Government work only with a newer version of Claude Desktop.

Two situations call for an update: an error message telling you a newer version is needed, or a missing model that a colleague on your tier has, which is your case. Update Claude Desktop yourself, or ask your IT administrator to update it for you.